Moving a survivor's Signal conversation into a victim services console, with personal details redacted, required several engineering steps. The starting point was the command-line interface Signal offers developers for building connectors into support platforms. Engineers wired it into AWS, routed conversations to the console, and implemented redaction logic. William Bondurant, CTO of RAINN (the Rape, Abuse & Incest National Network), gave this account of how his organization's Signal integration was built.